Query parameters are not part of the Security posture results endpoint in Claude Platform's Compliance API. `GET /v1/compliance/organizations/{organization_id}/security_posture` defines none, and it does not ignore extras: including any query parameter at all gets a 400. The `anthropic-version` header works the opposite way. It must be sent on every request, for example as `anthropic-version: 2026-10-21`, and leaving it off also gets a 400.